**What's the CLI flag for narrowing a session's event list?**

*In Python I pass `types=[...]` when listing Managed Agents events. I guessed `--types` for the command line. Is that right, and what about raw curl?*

The CLI flag is singular: `--type`. Claude Managed Agents (beta) offers the same filter across interfaces when you list a session's past events, and it returns only the event types you specify. The name varies:

| Interface | Filter name |
|---|---|
| Python | `types` |
| curl | `types[]` |
| CLI | `--type` |
| C# and Go | `Types` |

The values are event type strings in the `{domain}.{action}` form, such as `agent.tool_use` or `agent.tool_result`. Leave the filter off to retrieve the session's full event history.